# Design note: where traffic and credentials go with a Claude for Government connector

A connector in Claude for Government points Claude at a Model Context Protocol (MCP) server, which publishes tools Claude can call. Several of its settings make more sense once it is clear how much happens on the member's own device.

**Connections start on the device.** Claude Desktop talks to the MCP server straight from each member's machine. Those machines must be able to reach the server, plus the sign-in provider when the server uses OAuth. There is no need to have Anthropic allow either address.

**A shared header goes to every member's app.** With **Header (shared secret)**, one fixed header, such as an authorization token, accompanies every request. The value is kept securely and is masked as `••••` once saved, yet each member's app receives it.

**Member tokens stay local.** With **OAuth (members sign in)**, each person signs in on first use and their tokens stay on their own machine. This option fits sign-in providers that support dynamic client registration, meaning apps can register themselves.

**None can still lead to a sign-in.** The **None** option is meant for servers that need no sign-in. If such a server requests one regardless, Claude Desktop lets each member sign in.

**With OAuth, the server picks the sign-in page.** Because members are sent to a page of the server's choosing, both OAuth options add a checkbox on the final step, where the administrator confirms that the server address is exactly the intended one. If sign-in takes place somewhere other than the server, as when a tenant ID is set for a Microsoft Entra app, the checkbox lists the sign-in address alongside the server address.